"Automatic Skill Chaining: REST API + Webhooks" is a reference guide inside the general skill of the partner-built Zoom plugin, which lives in Anthropic's knowledge-work-plugins repository on GitHub. The guide supplies executable patterns for multi-faceted workflows that need two kinds of work together. One is synchronous REST API operations, covered by the `zoom-rest-api` skill. The other is asynchronous event processing, covered by the `zoom-webhooks` skill. Its file is `automatic-skill-chaining-rest-webhooks.md`.